**Legacy ZDR's restriction on browser-side API calls**

A Legacy ZDR (legacy zero data retention) arrangement restricts where Claude API requests can originate. An organization that holds the arrangement cannot call the API directly from a browser, since the Claude API rejects that organization's cross-origin (CORS) requests. Web applications remain possible. The page in the browser talks to the organization's own back end, and that back end sends the request to the Claude API.